Before it takes a Slack channel out of Claude Tag, the Claude Tag API (beta, Claude Enterprise only) may need to check whether Claude is on there, and that check depends on reading certain settings. Sometimes the API is unable to read them. The channel then stays set up, and the caller should repeat the same removal request. Unlike the removal failures that come back as `400`, this one is reported with status `503`.